Survivors who want help without identifying themselves can use Signal or WhatsApp, two encrypted messaging platforms, to reach RAINN (the Rape, Abuse & Incest National Network). These options were added alongside the phone, online and text hotline that RAINN traditionally offered. A third platform, Telegram, was described as "coming soon" when RAINN's CTO, William Bondurant, spoke with Anthropic. "You don't have to give us any information about who you are," he said.